**Our older Claude Code install prints "Command output was lost: the temp filesystem at ... is full". Is that a separate problem from the "Disk full:" error?**

It is the earlier wording for the same family of errors. Before v2.1.309, Claude Code's disk-full messages included these:

- `Your disk quota is full on the filesystem with Claude Code's temp directory <dir> (EDQUOT)`
- `The filesystem with Claude Code's temp directory <dir>, or your disk quota on it, is full (ENOSPC)`
- `Command output was lost: the temp filesystem at <dir> is full`, or the variant ending `... is out of inodes`

Recovery is unchanged. Free space, inodes, or quota on the volume holding `<dir>`, or restart with `CLAUDE_CODE_TMPDIR` set to a directory on a volume with room, then have Claude rerun the command.